# How MCP tool results are typed in the TypeScript Agent SDK

A tool on a Model Context Protocol (MCP) server answers each call with a result object. The TypeScript Agent SDK uses the `CallToolResult` type from `@modelcontextprotocol/sdk/types.js` for it:

```typescript
type CallToolResult = {
  content: Array<{
    type: "text" | "image" | "audio" | "resource" | "resource_link";
    // Additional fields vary by type
  }>;
  structuredContent?: Record<string, unknown>;
  isError?: boolean;
};
```

Only `content` is required. Each block in that array has one of five types. The optional `structuredContent` is a JSON object that can travel alongside `content`, including when `content` holds image blocks, and `isError` is an optional boolean.

## Files returned by reference

A `resource_link` block points to a file by reference. From each such block Claude Code builds an `SDKMcpResourceLink`, a type that requires Agent SDK v0.3.257 or later. The list reaches the application in one of two places:

- `resourceLinks` on `SDKUserMessage.tool_use_result`.
- `resource_links` on `SDKTaskNotificationMessage`, when the call finished in the background.

The two spellings differ: camel case on the user message, snake case on the task notification.

## What an entry contains

Every entry has two strings: `uri`, as the server returned it, and `name`, the name the server gave the resource. Five fields appear only when the server set them: `title`, `description`, `mimeType`, `size` (a number of bytes) and `annotations` (the block's MCP annotations object).

Claude Code checks types while it builds the list. A block whose `uri` or `name` isn't a string is dropped entirely. A wrong type in an optional field costs only that field, so a block with a string in `size` still produces an entry, without `size`.